**Is there a Claude Code shortcut for adding user profiles to our Claude API backend? What's the order of operations?**

Yes, the Claude API skill bundled with Claude Code has a `user-profiles` subcommand that adds the code for user profiles, the per-end-customer records whose IDs go on your requests. First have the organization for end-customer traffic and the credentials ready. Next, run `claude update`. Then run this in Claude Code, in the repository that builds your requests:

```text
/claude-api user-profiles
```

The subcommand edits your code after you approve its plan, and it asks before sending API requests to test the changes. Have an engineer review the new code. That code sends no IDs until you turn on the setting named in the subcommand's final report.